### A tool that was never called and an error in the loop

A developer's logs show that a Python tool function did not execute, while the loop reading Claude's stream ended in an exception. Those two observations fit together. Under the streaming tool runner, a beta helper of the Claude API's Python SDK, tool input that cannot be parsed is never handed to the function. The failure shows up instead in the code iterating that turn's stream, and it takes the form of a `ValueError`. Handling belongs around the `for ... in runner` loop.